A repository you open in Claude Code has no way to remap the keys you type in vim editor mode. The reason is the scope of `vimInsertModeRemaps`, the key that turns a sequence such as `jj` into Escape in INSERT mode: only user settings and managed settings can hold it. To add your own remap, edit `~/.claude/settings.json` and not the project's `.claude/settings.json`. An organization can also supply remaps through its managed settings.